**I need dollar figures for a slide. What did caching do on a research-style agent benchmark?**

Anthropic priced its DeepResearch Bench II runs both with and without the prompt caching discount:

| Model | Per task, no caching | Per task, with caching |
| --- | --- | --- |
| Claude Fable 5.1 | $40.58 USD | $5.64 USD |
| Claude Sonnet 5.5 | $5.13 USD | $1.05 USD |

Those runs read 89% to 93% of their input tokens from the cache, which is the condition worth printing beside the numbers. Label them as Anthropic-internal and directional: they aren't guarantees, and your saving depends on how much input your own agent re-reads from the cache.